**Q: We've got company cards on Ramp and staff expenses in Expensify. What does the business-pulse skill from Anthropic's Small Business plugin actually look at in those two?**

For Ramp, the business-pulse skill sums the week's card spend from `ramp_get_transactions` and calls out any single transaction over 500 in the business's own currency. It also reads the account balance with `ramp_get_ramp_business_account_balance`, which is a read-only call. For Expensify, it uses the `Search` tool, also read-only, to get card spend and to count expenses that have no receipt. All of this goes into the Card spend section, which is included only if the connector is available.